Security posture results are the outcomes that the Security posture page in claude.ai assigns when it evaluates its list of controls, each control being one recommended setting or practice. Every control receives exactly one result out of four. The identifiers are `passed` (Passed), `failed` (Failed), `not_attested` (Not attested), and `descriptive` (Descriptive). The third belongs to manual controls with no attestation (a person's recorded statement) in effect, and the fourth marks controls that are not rated.